**Handling PDFs, Word documents and text files**

Legal documents in the real world don't all arrive in one format: one contract may be a PDF, another a Word document, and a third a plain text file. A Claude summarization prototype that extracts text only from PDFs leaves the other two unhandled. Before deploying to production, developers should work out which formats will come in and confirm that each one can be converted. That conversion is the responsibility of the data extraction pipeline.